Essentiel is the lowest plan that qualifies a Pennylane customer to use Claude with their accounting data, since access is restricted to paid plans described as "Essentiel and above." On top of the plan requirement, every user stays within their existing permissions on the platform. Both limits govern the Pennylane connector, which gives Claude read-only access to data in Pennylane, an accounting and financial management platform.